**Q: I'm new to testing Claude Code plugins. What goes at the top of a grader file, and can I make one check matter more than the others?**

In a Claude Code plugin eval suite, run with `claude plugin eval` (Claude Code v2.1.269 or later), a grader is a pass/fail check on what Claude produced. Its frontmatter sets `type`, which picks the kind of check. Two more fields are optional. `weight` makes that grader count for more of the run's score, which is the setting you're asking about. `arm` controls how the grader is scored against the no-plugin baseline, meaning the runs made without your plugin loaded. A minimal grader file under a case's `graders/` directory sets only the type:

```markdown
---
type: llm
---

PASS if <what a correct response contains>.
FAIL if <what a wrong or missing response looks like>.
```